**Q: We use Perforce. Claude Code silently overwrites read-only files and there's no setting to stop that, correct?**

That is no longer correct. Claude Code 2.1.98 added an environment variable for this case, `CLAUDE_CODE_PERFORCE_MODE`. When it is set, the Edit, Write and NotebookEdit tools fail on read-only files instead of silently overwriting them, and the failure carries a hint to run `p4 edit`, the Perforce command that opens a file for editing. The protection depends on the variable: it applies only when `CLAUDE_CODE_PERFORCE_MODE` is set, and it covers those three file-changing tools.